**Which step failed and which HTTP response was captured**

Validation of a Managed Agents vault credential in the beta Claude API runs a probe, and two object types carry details about it. One detail is an HTTP response captured while the credential validation probe ran, which is represented by `BetaManagedAgentsRefreshHTTPResponse`. The other detail is the step at which an MCP validation probe failed, and the type that describes it is `BetaManagedAgentsMCPProbe`.